**We haven't chosen a cloud for Claude yet. If I build refusal retries now, which beta name won't need changing later?**

Pick `fallback-credit-2026-07-01`. Both it and `fallback-credit-2026-06-01` are accepted on every platform that supports fallback credit, the Messages API beta that spares a retry on another model from paying to cache the conversation twice. Those platforms are the Claude API, Microsoft Foundry, Claude Platform on AWS, Amazon Bedrock, Amazon Bedrock (bedrock-runtime), and Claude Models on Google Cloud in both its Anthropic managed and Google managed forms. The `server-side-fallback-2026-07-01` and `server-side-fallback-2026-06-01` headers are less portable: they aren't listed for either Bedrock offering or for Google managed. Supported models differ by platform, so check your models when you choose.